The Hermoso Ads Reporting plugin for Claude includes four items. The first shares the plugin's name, Hermoso Ads Reporting, and connects to app.hermoso.ai. The other three are components named `ads-report`, `campaign-analyst` and `site-analytics`, which cover performance reporting across ad accounts, analysis of a paid-ads account and website analytics respectively.